**`ANTHROPIC_AUTH_TOKEN` and its two sibling variables outside the default provider**

`ANTHROPIC_AUTH_TOKEN`, like `ANTHROPIC_API_KEY` and `ANTHROPIC_BASE_URL`, does nothing on a self-hosted Claude Managed Agents server once `inference.provider` is `bedrock`, `vertex`, `foundry`, or `gateway`. The server ignores all three, and it needs no Claude API key under any of those values. A single exception exists: with a model gateway that you run, you can tell the server to read the gateway's key from one of these variables, and then it reads that variable.